The default retry behavior of the Anthropic Ruby SDK covers six kinds of failure when calling the Claude API: connection errors, timeouts, 408 Request Timeout, 409 Conflict, 429 Too Many Requests, and 5xx server errors. For any of these, the SDK retries up to two times, which makes three attempts when the original request is counted.